**Q: One of our developers picked "max" effort yesterday in a Claude Code session in the desktop app, and today it's back to "medium." Is the picker broken?**

That behavior matches a managed `effortLevel` policy. On Team or Enterprise plans, administrators can use this Claude Desktop key to set the default effort level for Claude Code sessions in Claude Desktop. The managed value applies fresh at the start of every session, even if someone changed the level from the picker in an earlier one.

The key is a string with a default of null, and the levels are `low`, `medium`, `high`, `xhigh` and `max`. It requires Claude Desktop version 1.25927.0 or later. Cowork sessions in Claude Desktop aren't affected, because the policy doesn't apply to them.